**Does the part fit its stock once cleanup is allowed for?**

A part that fits its stock only when no cleanup is allowed needs to be flagged during estimating. To detect that case, Claude adds the cleanup allowance to the part envelope, notes where the allowance came from, and compares the total against the stock. The stock itself, in material, form and size, comes from the drawing or its material spec. This fit check belongs to the stock step of the drawing-based C2 build in the Claude for Manufacturing plugin's rfq-to-quote skill.